**What `/bug` and `/feedback` reports include in Claude Code**

`/bug` and `/feedback` are Claude Code's reporting commands, and version 2.1.273 (September 15, 2026) narrowed what their reports took from the last API request. Only the model-behavior params were kept: the model, the system prompt and the tools. Request metadata was omitted, and so were any `CLAUDE_CODE_EXTRA_BODY` fields.